# Side by side: one connector call in Cowork, Claude Code and Claude Science transcripts

A connector is an MCP server that Claude uses during a session. Local session transcripts from the Compliance API (Claude Enterprise only, with some product coverage in beta) record connector use differently by product.

| | Cowork, Claude Code | Claude Science |
| --- | --- | --- |
| How the call is made | As its own tool | From code run through the `repl` tool |
| `name` of the `tool_use` block | `mcp__<server>__<tool>` | `repl` |
| Where the server and tool appear | In `name` | In the code inside `input`, such as `host.mcp("<server>", "<tool>", ...)` |
| What to match on | The tool name | The parsed `input` code |

No block in a Claude Science transcript is ever named after a connector, and connector output reaches the matching `tool_result` only where the code printed it.

The block shapes are the same for all three products. A `tool_use` block has `id`, `name`, `input` and `truncated`, and `input` is a JSON-encoded string rather than an object. A `tool_result` block has `tool_use_id`, `name`, `is_error`, `truncated` and a `content` array of `text` entries. A `text` block has `text` and `truncated`. MCP calls and results, along with most server tool calls and results, are normalized into the two tool shapes, while any other block type becomes a `[<block type> content not shown]` placeholder.

Truncation matters most for Claude Science, because the 10,000-byte default on `input` can cut long code before the connector call shows up. Request those transcripts with `tool_use_input_max_bytes=-1`. A string that exceeds its cap ends on a character boundary, gains a suffix such as `…[truncated; pass tool_result_max_bytes=-1 for the server max]`, and its block reports `"truncated": true`. Such an `input` is no longer valid JSON: parse only untruncated blocks, or raise the cap and fetch again.